`config` is the read-only nested attribute of the `anthropic_beta_environment` data source, in the public beta Anthropic Terraform provider, that holds the environment configuration. An environment is either Anthropic Cloud or self-hosted, and `config` has one nested block for each type. The `cloud` block has further nested settings, whereas the nested schema for `self_hosted` lists no attributes at all.

```text
config.cloud        (Attributes)
config.self_hosted  (Attributes, no attributes listed)
```